**From a first draft to a measured, revised prompt**

A developer who wants to improve a prompt for Claude writes a first version, gathers sample inputs, runs the resulting prompts through Claude, has a grader score what comes back, and then edits the prompt and goes around again. Drafting, building the dataset, running Claude, grading, and changing and repeating make five steps. Claude Academy presents this sequence as a typical prompt evaluation (eval) workflow in its course "Claude with Google Cloud's Vertex AI".